An operations lead at a logistics company is tired of emailing staff setup instructions. She wants everyone to have the shipping-report toolkit without lifting a finger, and she wants the house style toolkit to stay on no matter what.

On Team and Enterprise plans, an organization can install a Claude plugin, a bundle of skills, connectors, commands, and agents, for its members in one of two ways:

- **Installed by default**: the plugin is already in each member's plugins list without the member adding it, and the member can turn it off.
- **Required**: the plugin is installed and always on. Members can't turn it off or remove it.

The shipping-report plugin suits **Installed by default**, since people who don't need it can switch it off. The house style plugin suits **Required**.